`/ai-governance-legal:policy-monitor` is the command that runs the policy-monitor skill in Anthropic's claude-for-legal repository, and its argument decides the mode. Run with no argument, with `--sweep`, or triggered by a schedule, it enters sweep mode and compares saved outputs with the AI policy. Given a description of a proposed AI practice, it enters direct query mode. The skill's two sample invocations show each case:

```
/ai-governance-legal:policy-monitor
/ai-governance-legal:policy-monitor "We want to use AI to automatically flag expense reports for review"
```